**Linear input growth in the tool runner**

The Anthropic Python SDK's beta tool runner (`client.beta.messages.tool_runner`), when used without compaction of its conversation history, shows linear growth in per-turn input, because every turn adds more tokens to what is sent to Claude. The result is high token consumption, and context limits can be reached quickly. In the Claude Cookbook baseline of November 24, 2025, where `claude-sonnet-4-6` processed 5 support tickets, input stood at 1,537 tokens on turn 1 and had climbed to 9,475 tokens by turn 37.